**Set `agent` in `settings.json`. Does it apply to sessions I dispatch from `claude agents`? Can I override it?**

Yes to both, starting with Claude Code 2.1.157 (May 29, 2026). In that release, `claude agents` began honoring the `agent` field in `settings.json` for dispatched sessions, which are the sessions you launch from the agents view. The release also provided an override, the `--agent <name>` flag. In practice the settings field supplies the agent that dispatched sessions use, and passing `--agent` with a different agent's name takes precedence over it. If your `agent` setting seems to have no effect on dispatched sessions, check with `claude --version` that you are on 2.1.157 or later.